**Our app calls Claude through Bedrock. I can just use Anthropic's per-token prices for the eval budget, since it's the same model, can't I?**

That isn't a safe assumption. Anthropic's per-token model prices are first-party pricing, and they don't necessarily apply when the app runs Claude on Bedrock, Vertex, or another provider. For an eval cost estimate on one of those platforms, get the provider's rate card that applies to your account and use it.

The rest of the method stays the same. Measure tokens from the pilot run's actual `usage`, then multiply by the per-token prices of the provider serving the calls, pricing each `usage` field, including cache writes and cache reads.